**Decision guide: when to send Claude more than one image**

Three different vision problems are handled by adding pictures to a Messages API request. The cases below come from the Claude Cookbook vision notebook published May 8, 2024, which uses the Anthropic Python SDK and sets its model to `claude-opus-5-5`.

**Is the picture very large?** Cut it into chunks and send each chunk as a separate image block in the same message. A long receipt is the typical case. When the notebook sent one receipt as two images with "Output the name of the restaurant and the total.", Claude replied with The Breakfast Club and $78.86.

**Does Claude misinterpret what the picture shows?** Use few-shot prompting, in which solved examples precede the real question. The notebook's first attempt at a speedometer produced 140 kilometers/hour, which was the wrong unit. Two example exchanges were then added: an image of 70 answered with "You are going 70 miles per hour." and an image of 100 answered with "You are going 100 miles per hour." The next answer was the correct 140 miles per hour. Few-shot prompting with images doesn't always work, so treat it as something to try on your use case.

**Do you need to know which known item appears in a photo?** Supply reference images of the candidate items along with the target photo. Claude uses the information in the references to answer questions about the target, as it did when the notebook asked it to identify a type of pant from three product pictures.

The layouts differ. Chunks and references share one `user` message, while few-shot examples are spread across alternating `user` and `assistant` turns.